While students are reading, doing word work, writing or sorting, the teacher has at least three look-fors for that phase, each stating the particular behavior to watch, its importance for the standard, and the action to take. Discussion phases come with prompts that are specific and depend on the text, since generic prompts are not accepted. Both requirements govern the "Lesson sequence" part of ELA plans written by the `k12-lesson-plan-creation` skill, which Anthropic includes with Claude for Teachers.